An ARM64 PC still running Windows 10 needs its own ARM64 installer to get the Claude Desktop app, because the regular Windows download covers ARM64 only on Windows 11. A PC with an x64 processor uses the regular Windows download, as does an ARM64 machine on Windows 11. Mac owners have no choice to make between chips, since one universal macOS build of Claude Desktop runs on Apple Silicon and on Intel.